**Finding the automated tool loop on a Claude SDK client**

To have the SDK drive an agent's cycle of API calls and tool executions, start from the client, go to beta, then to messages. Go developers call `client.Beta.Messages.NewToolRunner()`, and C# developers call `client.Beta.Messages.ToolRunner()`. PHP writes the path with arrows, as `$client->beta->messages->toolRunner()`, while Java chains methods, as `client.beta().messages().toolRunner()`. TypeScript uses camel case in `client.beta.messages.toolRunner()`, and Python uses snake case in `client.beta.messages.tool_runner()`. All six calls lead to the Claude SDK feature known as the tool runner.